A developer who lists, creates, or updates memories through the Claude API's beta memory endpoints, then fetches one with Retrieve a Memory, will see `content` left out of the first three kinds of response and present in the last, provided no option was set. The difference comes from the default of the optional `view` query parameter, which is `basic` for list, create, and update operations and `full` for retrieve operations.